# Troubleshooting: a Claude prompt eval returns mixed scores

**Symptom.** You ran a set of test questions through Claude, graded the answers, and got uneven results such as 10, 4 and 9. It isn't clear whether the prompt is good or what to do next.

**Background.** In the prompt evaluation workflow taught in the Claude Academy course on Claude with Amazon Bedrock, step 4 feeds each question-answer pair into a grader. The grader evaluates the quality of Claude's response and assigns a score, typically on a scale of 1 to 10.

**Read the individual scores.** On that typical scale:

- A 10 is a perfect answer with no room for improvement.
- A 4 means there is definitely room for improvement.
- A 1 marks a poor or incorrect response.

The set 10, 4, 9 therefore contains one perfect answer, one high score, and one answer that clearly could be better.

**Reduce them to one number.** The workflow averages the scores of all responses into a single performance metric for the prompt version:

```python
scores = [10, 4, 9]
average = sum(scores) / len(scores)
```

The course example reports this average as 7.66. When it comes from your first prompt draft, the figure is your baseline score.

**Fix.** With a baseline established, move to step 5 and change the prompt. One approach is to add more specific instructions that guide Claude's responses. Run the revised prompt through the entire pipeline again, from merging the dataset through grading and averaging, and compare the new average with the baseline to see which version performs better.